**Q: For assessing a target or an indication, Claude Science only pulls from public databases, correct?**

No, internal material is part of the picture too. Anthropic's Claude Science product guide lists target and indication assessment as drawing on five inputs: PubMed, ChEMBL, ClinicalTrials.gov, Open Targets and internal program files. The first four are public resources, and the fifth is a team's own program documentation. The guide places this use case in "Discover and plan," its name for the early stage of research, which it describes as reading, reconciling and designing across literature, public databases and the lab's prior results.